**New to Claude here. How much can I feed Claude Opus 4.6 at once, how long can its reply be, and can it look at screenshots?**

Claude Opus 4.6 has a context window of 1M tokens, which on this model fits about 750k words. A reply can be up to 128K tokens on the synchronous Messages API. That output figure is specific to synchronous requests, since the Message Batches API has a higher beta limit of 300K output tokens for this model with the `output-300k-2026-03-24` beta header.

Screenshots are fine as input, because Claude Opus 4.6 accepts both text and images. What it returns is text only, so it can answer questions about an image but will not send an image back.